A case in Anthropic's `legal-clinic` plugin for law school clinics is identified by the same ID in several places, including its intake record and the `case_id` field of `deadlines.yaml`. The folder that holds the case's client communication log has to be named with that same ID, and the rule is a single folder for each case. Putting these together, the log for any case is found at `client-comms/[case-id]/log.md`, where `[case-id]` stands for the shared ID.